`/written-consent`, the skill in the corporate-legal plugin of Anthropic's claude-for-legal repository that drafts unanimous written consents, does not determine whether an action legally requires board approval. That judgment belongs to the attorney. The skill also does not advise on director fiduciary duties or on resolving conflicts of interest. Its role with conflicts is limited to flagging them, and the attorney handles them from there.